# Questions and Answers: Planning Dimensions and Pitfalls in the capacity-plan Skill

**Along what lines does the capacity-plan skill organize a plan?**
The skill, found in the Operations plugin of Anthropic's knowledge-work-plugins repository, uses three planning dimensions: People, Budget and Time.

**Which items fall under People?**
There are four: available headcount and skills, current allocation and utilization, planned hires and when they will arrive, and capacity supplied by contractors and vendors.

**How does the skill treat money?**
Its Budget dimension includes the operating budget broken out by category, project-specific budgets, variance tracking, and a comparison of forecast vs. actual.

**What does Time add?**
Time brings in project timelines and the dependencies between them, critical path analysis, buffer and contingency planning, and deadline management.

**What mistakes does the skill warn about?**
It lists four common pitfalls. One is planning to 100% utilization, which leaves no buffer when surprises arrive. Another is ignoring how much time meetings consume and what context switching costs. A third is leaving vacation, holidays and sick time out of the plan. The last is counting every hour as equal, although creative work is not the same as admin work.

**How do the pitfalls relate to the dimensions?**
Overlooking absences and meeting load overstates the availability recorded under People. Planning to 100% removes the buffer and contingency that the Time dimension asks a planner to consider.